"Beta Service" is the status that Anthropic gives to signing in with Claude. The label marks the feature as prerelease software. Its use falls under your agreement with Anthropic, for example the Commercial Terms of Service, together with the Service Specific Terms. While the beta lasts, the endpoints you call, the parameters you send, and the way the feature behaves can all change. The feature also might not be suitable for production use.